**"Learning goal" in `k12-lesson-plan-creation` math plans**

"Learning goal" is the second section of a math lesson plan built by the `k12-lesson-plan-creation` skill in Anthropic's k12-teacher-skills repository. It has three parts. The Big Idea states the enduring understanding in one sentence. A SWBAT follows it. The Prerequisite names the prior standard by its code and adds one plain sentence on what students can already do and how today's lesson builds on it.